**Who can change artifact settings in Claude organizations**

The Owner and Primary Owner roles on Claude Team and Enterprise plans can change organization settings, including the ones that govern artifacts, the decks, docs, dashboards and other work that users create and share in Claude. Enterprise plans offer one more route: a person in a custom role that carries the appropriate admin permissions can change these settings too. Changes such as turning on Artifacts, enabling templates or managing sharing outside the organization need one of these roles.